Each entry in `items`, the list returned by the Anthropic Terraform provider's `anthropic_beta_telemetry_destinations` data source, describes one telemetry destination through ten read-only attributes. `id` is the unique destination ID, in the form `tdst_...`. `display_name` is a human-readable name and is null when none was set. The remaining attributes are `created_at`, `updated_at`, `endpoint_url`, `header_names`, `state`, `traces`, `workspaces` and `delivery_health`.